Before closing every route of a self-hosted Claude Managed Agents server to the server API key, check two things. One is that `auth.issuers`, the list of OpenID Connect issuers whose tokens the server accepts, has at least one entry, since refusing the key requires that. The other is whether anyone still runs admin CLI commands that take the key, because all such commands fail once it is refused. The switch is `auth.refuse_server_api_key: true` in the settings file, replacing the default of `false`.